**Q: I'm new to AI writing tools, and I have an interview transcript sitting in a folder. Is that the kind of thing Copy.ai can turn into an article?**

It is. Long-form content generation is one of the uses of Claude that Anthropic's case study on Copy.ai describes. On Copy.ai, a go-to-market AI platform, Claude powers the creation of blog posts, articles and thought leadership pieces. Two kinds of starting material are named for this work: interview transcripts and brief outlines. So either a transcript like yours or a short outline can serve as the input. Copy.ai was using the Claude 3 models (Opus, Sonnet and Haiku) when the case study was written.